**Q: I keep hearing that Harmonic works with Claude. What is it, and where do I find it?**

Harmonic is a listing in the Claude marketplace on claude.com, at claude.com/marketplace/plugins/harmonic. The page has an "Add to Claude" button for adding it. Its tagline is "Discover, research, and enrich companies and people," which covers the two kinds of subject it handles: companies, including startups, and the people behind them. The listing says it draws on Harmonic's proprietary data and names 23 tools. Among them are tools for enrichment, natural-language company search, saved searches, team network mapping and lists.